Management at an airline has just lowered its outlook for the year, and the analyst who covers the stock has a spreadsheet built on the old figures. He needs new estimates, a fresh valuation and a clear view of which changes are large enough to matter.

The model-update skill in the Earnings Reviewer plugin, available in the Claude marketplace, handles this work. According to the plugin's listing, it updates financial models with new data and names four kinds: quarterly earnings, management guidance, macro changes and revised assumptions. The airline's new outlook is management guidance, so it qualifies. With the new data, model-update does three things. It adjusts estimates, recalculates valuation and flags material changes. The same skill would apply if the trigger had been a shift in macro conditions or the analyst's own revised assumptions.